**One trace for a slow endpoint and its Claude calls: possible?**

*When a support ticket takes eight seconds to summarize, I open the trace and see a blank stretch where the model call happens. Do I need a separate dashboard for that part?*

A separate dashboard isn't needed for this. The Anthropic SDK supports OpenTelemetry, and the spans that it emits appear in your observability platform nested in your application's own traces. A span is the record of one operation within a trace. With tracing set up, the blank stretch in your summarizer's trace is filled by a span for the request that the SDK sent. The feature has stable status. To enable it, upgrade to the latest Anthropic SDK version and register a tracer provider, the OpenTelemetry object that creates spans and passes them to your exporter.